**Q: Can I mount my S3 skills folder at `/mnt/workspace/skills` on `anthropic_beta_bedrock_agent`?**

No. In this Anthropic Terraform provider resource, which defines a Managed Agents agent on Amazon Bedrock, `skills.s3_mount.mount_path` cannot be `/mnt/workspace`, `/mnt/memory`, or anything under either.

The field sets where the S3 folder is mounted in the sandbox. It must be a path under `/mnt/` made of letters, digits, `.`, `_`, `-` and `/`, with no empty, "." or ".." segment and no trailing `/`. The path can be up to 1024 characters, with up to 255 characters in each segment. A segment is the text between two `/`, or the text after the last `/`. A path such as `/mnt/skills` meets these rules.